**How do I trigger compaction myself in the Claude tool runner?**

*I want to decide when the context gets compacted, say right after a big step finishes. I already send `compact-2026-01-12`. Is that enough?*

That beta is for server-side compaction with a `compact_20260112` edit. Compacting when you choose needs the beta `compact-2026-09-04` instead.

The tool runner, the beta SDK helper that runs Claude's tool loop, offers a method for it. In Python, call `compact_before_next_turn()`, available in `anthropic` 1.7.0 and later. In TypeScript, call `compactBeforeNextTurn()`, available in `@anthropic-ai/sdk` 0.127.0 and later. Confirm that your model and platform are supported in the Availability section of `https://platform.claude.com/docs/en/build-with-claude/compaction-on-demand`.